Subagent replies follow particular timing in Claude Managed Agents (beta) when async tools are in use. After reading a script's output, a subagent can wait without replying to the primary thread. The server can remind it to reply, once, and that reminder adds a model request. The final reply to the primary thread is not delivered until the subagent's turn ends, although the subagent can send a message earlier than that.